**Wrong scores, blind spots and needless penalties**

An eval grader for a Claude-powered app can part ways with the app's owner in three ways. It can give a case a score the owner would not have given. It can miss a quality the owner values. It can also dock points for something that the owner finds harmless. Putting a handful of trial-graded cases in front of the owner and asking about each of these gaps in turn is the test used for approving the grading method, known as the grading sign-off.